`profile.programs` in the Python SDK exposes an end customer's standing in Enterprise Frontier Safeguards (EFS, beta) on Claude Models on Google Cloud (Google managed). Retrieve the profile by its `uprof_` ID and read `programs.efs.status`, spelled `Programs.Efs.Status` in C# and Go. Requests should be sent only once it is `active`. A `pending` value means checking again later, and `rejected` means that this end customer can't use EFS.

```python
client = anthropic.Anthropic()

profile = client.user_profiles.retrieve(profile_id)

print(profile.programs)
```